A program manager asks IT for a way to have Claude look through her Outlook mail, Teams content, and SharePoint files. A technician replies that the agency is rolling out a Claude pane in Excel, Word, and PowerPoint and assumes the request is covered.

The technician has mixed up two features of Claude for Government. The pane is Claude for Microsoft 365, an Office add-in (in early access) that opens Claude beside the workbook, document, or presentation being edited. What the manager describes is the Microsoft 365 connector, which lets Claude Desktop read the agency's Outlook, OneDrive, SharePoint, and Teams content.

The connector is a separate feature with its own setup. To meet her request, the agency sets up the Microsoft 365 connector for Claude Desktop; the add-in deployment is a different job with different steps.